Scattered around a surf-forecast startup's repo are a spreadsheet of sample questions, a scoring function someone wrote last spring and a shell script that calls its Claude-powered assistant. The new hire assigned to testing proposes a clean rebuild.

An eval for a Claude app has three pieces: test cases, a harness that runs the app over them, and a grader that scores outputs. The rule is to use whatever exists and build only what's missing. An informal spreadsheet counts as test cases. The scoring function gets wrapped, not rewritten. The script gets a thin adapter that emits `results.jsonl` and `traces/` for the report, and is not replaced by new scaffolding.

Which pieces are reused and which are added gets stated before any code is written. Since cases exist here, the cases, runner and grader are audited before deciding how much to reuse.